A documented pattern for organizing Model Context Protocol (MCP) primitives does not oblige any client or server to behave in a particular way when it comes from this group, and a recommendation from it is not an approved spec change, because recommendations travel through the SEP process. Approving spec changes and mandating implementations are both listed as out of scope for the MCP Progressive Disclosure Working Group.